**What are my options for scoping a GitHub Actions rule in Claude's Workload Identity Federation? Short list, please.**

There are four pins, all inside the federation rule's `match` block, which is the part compared against the claims in GitHub's identity token. Two go through `subject_prefix`, which tests the `sub` claim, and two go under `claims`:

- **Repository:** `subject_prefix: "repo:your-org/your-repo:*"`
- **Deployment environment:** `subject_prefix: "repo:your-org/your-repo:environment:production"`, with required reviewers gating that environment in GitHub
- **Branch:** `"ref": "refs/heads/main"` under `claims`
- **Owner:** `"repository_owner": "your-org"` under `claims`

Choose the narrowest scope that still lets your workflow authenticate. Avoid `repo:your-org/*` by itself, because it covers every repository in the organization and, lacking a `ref` constraint, pull-request runs from forks too.